**`access` and `instructions`: the two optional memory store settings**

`access` and `instructions` tune how a Claude Managed Agents session uses an attached memory store, a beta collection of text documents that persists across sessions. `access` takes `read_write`, which applies when the field is omitted, or `read_only`. `instructions` holds guidance for this session only, capped at 4,096 characters. The C# and Go SDKs capitalize the names as `Access` and `Instructions`. A Python resource entry using both:

```python
{
    "type": "memory_store",
    "memory_store_id": store.id,
    "access": "read_only",
    "instructions": "Consult these standards before writing a report.",
}
```